Tying a Claude API trace to the end user who triggered the request takes one piece of OpenTelemetry baggage, meaning a key-value pair sent in the W3C `baggage` header. Choose an opaque identifier for the person: an ID containing an email address is discarded by the API as a privacy protection. The API then records the identifier on the API spans for that request. The baggage key and the span attribute have the same name, `user.id`.